While reviewing a renovation proposal stored in Google Drive, an architect wants to leave a note, answer the client's question and mark a settled discussion as closed. The google-drive-api skill in Anthropic's claude-tag-plugins repository covers all three with the Google Drive API v3.

A new comment is created with `POST /files/{fileId}/comments` and the body `{"content": "..."}`. For an anchored comment, the body can optionally include `anchor` or `quotedFileContent`.

Answering and closing both go through replies. Posting to `/files/{fileId}/comments/{commentId}/replies` with `{"content": "..."}` adds a reply. Posting `{"action": "resolve"}` to the same path resolves the comment, and `{"action": "reopen"}` reopens it if the client changes his mind.

```
POST /files/{fileId}/comments/{commentId}/replies?fields=id
{"action": "resolve"}
```

Comment endpoints require an explicit `fields=` param, since they have no default.